**Q: How do I stop the Browser pane in Claude Desktop's Code tab from opening outside websites without breaking our developers' local previews?**

On third-party (3P) deployments, an admin can set `disableBrowserExternalNavigation` to `true` in Claude Code's `managed-settings.json`:

```json
{
  "disableBrowserExternalNavigation": true
}
```

Claude Desktop v1.22209.0 (2026-07-16) added this key. It keeps the Code tab's Browser pane limited to localhost, and the limit applies to both users and Claude. Local dev servers and file previews are unaffected, so your developers can keep previewing their own work in the pane.